Visitors to a natural-history museum chat with a guide app that calls several lookup tools, follows fixed curator instructions, draws on exhibit notes that are swapped out whenever a gallery changes, and remembers the whole visit. The developer wants an edit to the notes to leave the rest reusable.

Prompt caching on the Claude Messages API fits, using all four cache breakpoints. A breakpoint is a `"cache_control": {"type": "ephemeral"}` marker on a block. Put one on the last tool definition, one on the instructions, one on the retrieved documents (the RAG context), and one on the final user message. Updating the notes then reuses the tools and instructions segments, because a change invalidates only its own segment and what follows.

This layout suits RAG applications with large document contexts, agents using multiple tools, long-running conversations that must keep context, and prompts whose parts are optimized independently.